**Q: I've drafted a teaching plan and I'm worried some units come before pupils are ready for them. Can the Oak National Academy plugin for Claude sanity-check the order?**

It can, through the component called `audit-sequence`. The plugin's Claude marketplace listing says that `audit-sequence` checks a draft plan against two things. The first is Oak's thread-graph of coherently sequenced units. The second is the set of prior knowledge statements that each unit in that graph records. Your draft is therefore compared with Oak's own sequencing and with the prior knowledge attached to each unit. The listing names requests to audit, sanity-check or sequence-check a plan as the occasions for using `audit-sequence`, which matches what you are asking for.